**Q: New to Claude Code. Is there a setting that changes how Claude talks and formats its replies, so I don't have to ask every time?**

Yes, `outputStyle`. It selects an output style, which is a saved set of instructions that changes Claude's role, tone, and output format. You can name a built-in style, such as Explanatory or Learning, or a custom one that you wrote yourself.

The value is a string holding the style's name:

```json
{
  "outputStyle": "Learning"
}
```

Any settings file accepts the key: user (`~/.claude/settings.json`), project (`.claude/settings.json`), local (`.claude/settings.local.json`), or managed. It is unset by default, in which case Claude Code uses the default style.